**My GitHub credential is already in a vault, so the mounted repo in my Managed Agents session just picks it up from there, right?**

These are two separate places. In Claude Managed Agents (beta), the vault, a store of MCP server credentials attached through `vaultIDs`, holds the credential for the GitHub MCP server. The mounted repository is a session resource of type `github_repository`, and that entry has an `authorization_token` of its own. A PHP session using both looks like this:

```php
$session = $client->beta->sessions->create(
    agent: $agent->id,
    environmentID: $environment->id,
    asyncTools: ['type' => 'enabled'],
    vaultIDs: [$vault->id], // GitHub MCP credential
    resources: [
        [
            'type' => 'github_repository',
            'url' => 'https://github.com/org/repo',
            'mount_path' => '/workspace/repo',
            'authorization_token' => 'ghp_your_github_token', // repository token
        ],
    ],
);
```